A gap between building a content calendar and staging its posts can leave some scheduled dates in the past. Consider a calendar built April 1st and approved May 15th: an unchecked attempt to stage a post set for "April 30th 10:00 AM" comes back with a 400. The reason is that HubSpot answers with a validation error whenever a post's `scheduledAt` time has already gone by. Both the example and the claim about HubSpot's behavior appear in the gotchas file for canva-creator, a skill in Anthropic's Small Business plugin in the anthropics/knowledge-work-plugins repository.